# How to export every Claude Academy enrollment with curl

These steps retrieve all of an organization's Claude Academy enrollments, each of which shows one member's progress in one course, from the Claude API endpoint `GET /v1/organizations/academy/enrollments`.

**1. Confirm eligibility.** You need a Claude Enterprise organization without HIPAA readiness enabled. A Claude Platform (Claude Console) organization has no access to this endpoint. Put an Admin API key with the `read:academy` scope in `ANTHROPIC_API_KEY`.

**2. Choose a page size.** The optional `limit` parameter sets the number of items per page. It accepts 1 to 1000, and omitting it gives you 20. An export needs fewer requests at 1000.

**3. Choose a sort.** With no sort parameters, the endpoint uses `order_by=created_at` and `order=desc`, which puts the newest enrollments first. For a chronological export, set `order=asc`. The only other value for `order_by` is `updated_at`. When two enrollments share a timestamp, their `id` values decide the order.

**4. Request the first page.**

```bash
curl "https://api.anthropic.com/v1/organizations/academy/enrollments?limit=1000&order=asc" \
    -H 'anthropic-version: 2026-10-21' \
    -H "Authorization: Bearer $ANTHROPIC_API_KEY"
```

**5. Follow the token.** Next to the `data` array, the response carries `next_page`, which is either a string or null. When it is a string, save it as `NEXT_PAGE` and send it back in the `page` parameter:

```bash
curl -G https://api.anthropic.com/v1/organizations/academy/enrollments \
    -d limit=1000 -d order=asc \
    --data-urlencode "page=$NEXT_PAGE" \
    -H 'anthropic-version: 2026-10-21' \
    -H "Authorization: Bearer $ANTHROPIC_API_KEY"
```

**6. Repeat until `next_page` is null.** At that point there is no token left to send. `page` takes the token from the previous response, so a page number such as 2 is the wrong kind of value for it.